Ngozi is the operations manager of a logistics company. Claude has asked for confirmation of the company itself, and the job of responding has landed on her desk. She wants everything ready so she can finish in one sitting.

This is business verification on Claude, the form of verification done on behalf of an organization. Ngozi needs three identifying details about the company: its legal name, its address, and its business registration number. Company details alone are not enough. She also needs a valid government-issued photo ID as a physical document in her hand, along with a phone that has a camera, because a live selfie may be requested.

It is worth copying the registration number carefully, as an incorrect one is among the reasons a verification can fail.